One member of a Claude Tag workspace's settings is always null when read with the `anthropic_beta_claude_tag_slack_workspaces` data source of the Anthropic Terraform provider. It describes how Claude takes part in a channel, so channels are the only place it is stored, and it is never handed down from another settings level. Its possible forms are `always_awake`, `automatic`, `mention_only` and `thread`. The setting is `reply_mode`.